**Do older Claude Code Action workflows still run, and which version suits a new one?**

An existing v0.x workflow keeps working, according to the migration guide for `anthropics/claude-code-action`, although it produces deprecation warnings. That support is not promised indefinitely: the guide says that "Future versions may remove deprecated inputs entirely". For anyone writing a new workflow, the guide recommends a single version in all cases, and it is v1.0, referenced as `anthropics/claude-code-action@v1`.